**Q: If a Claude Managed Agents workflow runs a bunch of agents in parallel, does my main agent receive every result and decide what happens next?**

No, the workflow program does that. In Claude Managed Agents (beta), a workflow is a program written by the agent that your session runs. It can run many agents simultaneously, which is known as fanning out. When one of those agents finishes, its result returns to the program, not to the session's agent.

The program then determines which agents come next and writes the prompts for them, and it can hand one agent's result to another. As an example, three agents read contracts in parallel, and the program passes what they returned to a fourth agent that reconciles the findings.